**Server-side fallback: API and platform limits**

Server-side fallback, which reruns a refused request on another model within one call, is restricted in two ways. By API, it's available on the Messages API alone and not with Managed Agents. By platform, it's supported in these places:

| Platform | Status |
|---|---|
| Claude API | beta |
| Claude Models on Google Cloud (Anthropic managed) | beta |

Requests carry the `server-side-fallback-2026-07-01` beta.